The Claude Console offers three kinds of expiration choice when someone creates an API key or an Admin API key. The first is a preset, of which there are four: 3 hours, 1 day, 7 days, or 30 days. The second is a custom duration. The third, labeled Never, gives the key no expiration date.